Where a subscription is billed affects how soon the larger Claude API credit shows up in the linked Claude Console organization. The general rule is an immediate prorated grant of API credits, followed by $200 USD in every billing cycle. Someone who subscribes through Google Play gets the $200 USD credit later, though no later than the next renewal. These timings describe the upgrade from Claude Max to Claude Ultra.